**`ErrorType` and `stop_details` in the Anthropic C# SDK**

`ErrorType` is a property on the API error exceptions of the Anthropic C# SDK, added in version 12.10.0 on 2026-03-31. `stop_details` is a structured field on message responses, added the next day in version 12.11.0 (2026-04-01). Version 12.11.0 also changed the client itself by enabling gzip decompression.